**Notion and Canva Output in the Small-Business Plugin, Compared**

Two of the stored output preferences in Anthropic's small-business plugin, `notion` and `canva`, send a skill's deliverable to an outside tool through a connector. The plugin's artifact style guide treats them alike in some ways and gives different mechanics for each.

| | `notion` | `canva` |
|---|---|---|
| Deliverable | A Notion page | A Canva Doc |
| Route | The Notion connector, in the owner's chosen workspace location | The Canva connector |
| Existing work | An existing page is never overwritten | Always a new design, never an edit of an existing one |
| Not connected this run | Say so, fall back to the visual artifact | Say so, fall back to the visual artifact |

The visual artifact is the plugin's default house-style HTML page, and the fallback exists so that a missing connector never blocks the deliverable.

For Notion, the guide classes page creation as a write. The skill therefore names the destination before it creates anything, and it tells the owner that the stored preference is the reason for the format.

For Canva, the guide spells out the calls. The first, `generate-design`, takes design type `doc`, verbatim on and the full content in the query, and it yields candidates instead of a finished design. The second, `create-design-from-candidate`, runs on the first candidate and produces the design id and link for the owner. A connector that offers `create-design` lets that one call stand in for the pair.

Canva also has a titling step so that runs never collide. The skill uses `read-design` to open a transaction, makes a single `update_title` operation in `edit-design` containing the page title, business and date, and commits it.